**Once the user leaves the meeting, teardown of a Zoom Meeting SDK Windows app is finished, correct? And is there anything to look at before pushing an update?**

Leaving is only part of it. The Meeting SDK Windows preflight runbook in the Zoom plugin for Claude says to leave the meeting and also release SDK resources cleanly. It further says to remove listeners and subscriptions during component or app teardown. On your second question, the runbook has one upgrade item: re-check Zoom's quarterly version enforcement windows before release updates. All three points appear in step 5 of the runbook, titled "Confirm Cleanup + Upgrade Posture".